**I'm writing retry logic for Claude Admin API project tags. I normally avoid repeating a POST after a 503, in case it gets applied twice. Is that needed here, and what about 429?**

Repeating it is fine here. For the project tags beta (beta header `ce-project-tags-2026-10-09`), handle the two statuses this way:

* **`429`:** Read the `retry-after` header, wait that number of seconds, and then send the request again.
* **`503`:** Send the request again.

After a `503` on a `POST` request, the change might already be in place, so the error doesn't prove that nothing happened. A repeat leaves the same result, whether or not the first attempt was applied.